**Inheriting an agent you didn't configure**

Taking over someone else's agent raises the question of how its settings, environments and vaults compare with Anthropic's secure deployment guide for Claude Managed Agents (beta). Claude Code can produce that comparison without changing anything, reporting settings to change with recommended values plus questions left for you. With Claude Code updated and the `ant` CLI set up for the workspace the agent lives in, run the `managed-agents-secure` command of the Claude API skill:

```text
/claude-api managed-agents-secure
```